Installing Anthropic's Claude GitHub App is how Claude Tag connects to github.com, but a team running its own GitHub instance builds the app itself. You create a GitHub App on that instance and then register it, in a setup that Claude Tag and Claude Code have in common. The steps for this GitHub Enterprise Server (GHES) path are in the Claude Code GitHub Enterprise Server guide.